Code review at a translation bureau turns up a handler that indexes each Claude transcript for search and only then replies to Anthropic. The handler never blocks anything, yet translators wait on the indexing step.

The handler is an archiving server for Inference hooks, a Claude Enterprise-only feature in which Anthropic posts each governed request to the organization's server and waits for a verdict. An archive should respond first and persist second, which keeps its round trip out of the user's critical path. In this Python handler method, `index_transcript` is the bureau's own function:

```python
def do_POST(self):
    body = self.rfile.read(int(self.headers.get("Content-Length", 0)))
    verdict = b'{"action": "allow"}'
    self.send_response(200)
    self.send_header("Content-Type", "application/json")
    self.send_header("Content-Length", str(len(verdict)))
    self.end_headers()
    self.wfile.write(verdict)
    index_transcript(body)  # only after the verdict is sent
```

As written, the method accepts unsigned requests too, so it needs signature verification before enforcement is turned on.